Late on a Friday, an on-call incident responder hears about a newly discovered attack and wonders whether anyone has cut the scramble to find every exposed machine down from days of work. Kai, a cybersecurity startup using Claude as the analysis layer of its autonomous defense platform, reports having done so.

The Kai case study on claude.com says Kai with Claude reduced zero-day and supply-chain attack response from days or weeks to a few minutes. Three things happened autonomously in that time: all affected assets were identified, mitigation steps were generated, and threat hunting was launched. The case study also gives a specific instance. When threat intelligence identified a new supply chain attack, Kai delivered a remediation solution within minutes.